On the morning of a pilot, an IT administrator at a publishing house connects a brand-new AWS account to Claude apps gateway with Amazon Bedrock as the model upstream. Developers sign in, but their requests come back with `403 AccessDeniedException`.

Two account-level causes fit a new account. It may not have submitted Anthropic's one-time use case form, which is done from the Model catalog in the Bedrock console. Alternatively, the AWS Marketplace subscription that starts automatically on the account's first invoke may still be in progress.

The administrator submits the form if nobody has. If it was only just submitted, or this is the first time the account has invoked the model, the fix is to retry after a few minutes. A 403 can also come from the gateway task role's policy lacking the inference-profile or foundation-model ARNs.